To keep a third-party MCP server from writing to a plant's system, connect it with an account that can only read. The word "read-only" on a listing enforces nothing, so the limit has to sit in the credential itself, and contradictory listings are treated as a sign that the server can write. This rule belongs to the security review for community servers, Tier 2 of the seven-tier access ladder in the custom-connector skill of Claude for Manufacturing.